**Q: We're building an agent with a big tool catalog on Claude Opus 5.6 and want every tool's arguments schema-checked. Is there a ceiling on how many we can mark that way?**

Yes, 256 per request. The feature you're describing is strict tool use, part of structured outputs in the Claude API: setting `strict: true` on a tool holds its inputs to the tool's schema. A request to Claude Opus 5.6 or Claude Sonnet 5.6 can have up to 256 strict tools.

With a large catalog, also check each schema for keywords outside JSON Schema. On these two models, a keyword such as `nullable` or `x-order` returns a 400, and the SDKs leave such keywords in strict tools.